# Postmortem: The Skill Fix That Never Reached the Agent

**Product:** Claude Managed Agents (beta `managed-agents-2026-04-01`), cloud sandbox.

**Background.** A skill is a filesystem-based resource of workflows and context that an agent loads when a task calls for it. This team keeps a release-notes skill at `.claude/skills/release-notes/SKILL.md` in a repository that its sessions mount through a `github_repository` resource.

**What happened.** An engineer saw the agent format changelogs incorrectly and pushed a corrected `SKILL.md` to the default branch while the session was running. The output stayed the same. The engineer then added a second repository, which held another fixed copy of the skill, to the live session. That had no effect either. A new session was started, and it still loaded the old skill.

**Causes.**

1. The push came too late. A session scans a mounted repository for skills once, at session start, and commits that land afterward are not picked up.
2. The second repository arrived too late as well. A repository added to a running session is never scanned, so its `.claude/skills` content was not loaded.
3. The new session read the wrong state. Skills come from whatever is checked out at start, and the resource's `checkout` named an older commit that predated the fix. The default branch is used only when `checkout` names no branch or commit.

**Resolution.** The team pointed `checkout` at the branch that contained the correction and started another session, which loaded the updated skill.

**Follow-up actions.**

- After changing a repository skill, start a new session instead of waiting for the current one to refresh.
- Mount every repository whose skills are needed when the session starts.
- Confirm that the branch or commit in `checkout` contains the change.